Writing every piece of domain expertise directly into an agent's prompts is not the only way to specialize it. Knowledge, workflows and tool integrations that lie beyond the agent's base capabilities can be packaged as separate modules, which the agent uses at the point when they are needed. These packages are called Agent Skills, and extending an agent with them is one of the design best practices in Anthropic's guide "Building effective AI agents."